New users who want a short walkthrough of handing work to Claude in Claude Cowork can cover the basics in 4 minutes of video. Folder access and connector setup, a first delegated task, and a review of Claude's plan before it changes anything on the computer are the topics shown. Claude Academy hosts this tutorial under the title "Delegating your first task in Claude Cowork".